Noor asks Claude Code to draft a commit message and put it on her clipboard. Claude pipes the text to `pbcopy`, but when she pastes, she gets the link she copied an hour ago. She adds `pbcopy *` to the `excludedCommands` setting and tries again, with the same result.

Her session has sandboxing on. From inside a sandboxed Bash command, clipboard utilities such as `pbcopy`, `xclip`, and `wl-copy` can fail to reach the system clipboard, which leaves it unchanged. When Claude pipes text to one of these tools, adding `pbcopy *`, `wl-copy *`, or `xclip *` to `excludedCommands` doesn't take that call out of the sandbox on its own.

The fix is to ask Claude to print the message in its response and then run `/copy`, which sandboxing doesn't block.